Priya, a hobbyist game developer on Claude Max, writes code with Claude Code on weekends. She is happy for her sessions to help make Claude better, but she wants to know how long they would be kept, and whether last year's untouched chats count too.

The relevant control is the model training setting, called Model Improvement in Privacy Settings. When a user of Claude Free, Pro or Max allows Anthropic to use chats or coding sessions to improve Claude, Anthropic may retain that data in a de-identified format for up to 5 years in its model training pipelines.

That 5-year period applies only to new or resumed chats after the setting has been enabled. Priya's older chats fall outside it unless she resumes them. A session that she starts, or an old chat that she picks up again, after enabling the setting falls within it.